**Take a workspace off a federation rule, Claude API: what's the request?**

Use a `DELETE` that names both the federation rule and the workspace in the path:

```
DELETE /v1/organizations/federation_rules/{federation_rule_id}/workspaces/{workspace_id}
```

This is the only Federation endpoint in the Claude API that uses the DELETE method; every other call for workload identity federation issuers, rules and rule workspaces is a `GET` or a `POST`. The request requires an OAuth access token with the `org:admin` scope, available from `ant auth login --scope org:admin` or a workload identity federation rule. Admin API keys are not accepted.